**`receive_response()` between `client.query()` calls (Python)**

In the Python Claude Agent SDK, the `receive_response()` loop on a `ClaudeSDKClient` reads Claude's response to a message. Calling `client.query()` with the next message after that loop ends makes Claude answer each message in its own response. The pair of calls repeats once per message:

```python
from claude_agent_sdk import ClaudeSDKClient

async def main():
    async with ClaudeSDKClient() as client:
        await client.query("Explain in two sentences what a message queue does.")
        async for message in client.receive_response():
            print(message)

        await client.query("Give one example.")
        async for message in client.receive_response():
            print(message)
```